**Q: I'm fairly new to this. If language models are so capable, why would Accenture say a model on its own isn't enough for hard tasks?**

Accenture gave two reasons in its outlook for Anthropic's 2026 State of AI Agents report. Standalone language models, it said, struggle with complex tasks because they lack external context and because they can't take action independently. Accenture's answer was to pair the models with conversational interfaces, which let people work with AI through natural dialogue rather than rigid commands. According to Accenture, that pairing unlocks new capabilities, and the example it offered was coding through dialogue. The claim was a general one about standalone language models, made as part of Accenture's forecast for enterprise AI in 2026.